**Exercise: five organizations, one request for Claude Code metrics**

Each organization below wants to chart developer productivity from Claude Code on a custom dashboard. The tool made for this is the Claude Code Analytics Admin API, which serves daily aggregated usage metrics at `/v1/organizations/usage_report/claude_code` and forms part of the Admin API. Decide what each one should do, then compare with the answers.

1. A logistics company has a Claude Console organization and uses the Claude API.
2. A freelance developer has an individual Claude Console account.
3. A design studio is on the claude.ai Team plan.
4. A retailer uses Claude Platform on AWS.
5. A manufacturer is a Claude Enterprise organization and wants data on its claude.ai users.

**Answers**

1. The logistics company can use the Admin API with its Console organization, so it can call the endpoint with Admin API credentials.
2. The freelancer can't create an Admin API key from an individual account. The first step is to set up an organization on the Organization settings page in the Claude Console (`platform.claude.com/settings/organization`).
3. The studio can't use the endpoint, because the Admin API isn't available to organizations on the claude.ai Team plan.
4. The retailer views Claude Code usage on the **Usage** page in the Claude Console. The Claude Code Analytics API is offered on the Claude API, and the Usage page is the route for Claude Platform on AWS.
5. The manufacturer needs the Claude Enterprise Analytics API, which reports Claude Code activity for claude.ai users. The key type changes too: that API uses an Analytics API key instead of an Admin API key.